A developer building a real-estate listing writer has decided to ask that Anthropic not store prompts and responses after each call returns. The product uses the Claude API today, and a second deployment on Claude Platform on AWS is planned. He wants to know whom to ask.

What he wants is zero data retention (ZDR), and the contact depends on the platform:

- **Claude API:** the Anthropic sales team, at `https://claude.com/contact-sales`.
- **Claude Platform on AWS:** the customer's Anthropic account representative.
- **Claude Models on Google Cloud (Anthropic managed):** also the Anthropic account representative.

So he writes to sales about the current Claude API usage and goes to his account representative for the AWS deployment. Claude in Microsoft Foundry has separate instructions, found in Anthropic's documentation under "Legacy ZDR on Claude in Microsoft Foundry".